**Our Inference hooks file checks are flaky, but prompt checks work fine. Those have separate circuit breakers, so prompts are safe, right?**

No, there is one shared breaker. In Inference hooks for Claude Enterprise, the circuit breaker is the mechanism that stops calls to your AI security server after sustained failures. Failed file checks (a beta feature) count toward the very same breaker as failed prompt checks and failed tool call checks.

Once it trips, checks of every kind stop, whichever kind caused the failures. A server that handles prompts perfectly but keeps failing on files can end up with prompt and tool call inspection halted as well, and your **Failure handling** setting then applies to every inspected request.